A 400 error in Claude Managed Agents (beta) can come from a naming clash between a listed agent and the advisor, the model that gives the primary thread mid-turn guidance. Enabling the advisor claims one name for it, and a configuration that then lists an agent under that exact name is rejected. The name in question is `anthropic.advisor`.